**Q: One of the identity providers we'd registered for workload authentication got archived. Is there a record of that, and how do I tell which provider it was?**

The Claude Compliance API activity feed (`GET /v1/compliance/activities`) records this as `platform_federation_issuer_archived`, meaning that an OIDC federation issuer was archived. A federation issuer is a registered external identity provider that federation rules can trust for workload authentication.

The activity's `federation_issuer_id` field holds the tagged ID of the archived issuer, and `actor` identifies who acted. The archive activity has no URL field. The `platform_federation_issuer_created` activity carries both `federation_issuer_id` and `issuer_url`, so matching on the ID gives you the provider's URL.

```
GET /v1/compliance/activities?activity_types[]=platform_federation_issuer_archived
```